# Typing the label result so the compiler catches gaps

A language school's developer is writing its upload screening service in TypeScript. The classification result is typed as "a list of labels or an error string", and real requests keep failing validation.

In Inference hooks file checks (beta, Claude Enterprise organizations only), the file frame sent to the AI security server has a `sensitivity_labels` object for Microsoft Purview labels, with four types:

```typescript
type SensitivityLabels =
  | { type: "found"; labels: unknown[] }
  | { type: "not_applicable" }
  | { type: "unreadable"; reason: string | null }
  | { type: "not_checked"; reason: string | null };
```

`not_applicable` means Anthropic doesn't read labels from that kind of file, such as an image or text file. `unreadable` means the file can hold a label, but something in the file prevented reading one. `not_checked` means Anthropic didn't read the labels or the read didn't finish. Only those last two carry `reason`, which is `null` when no other reason fits.